The `org_limit` field in a Set Workspace Rate Limits response, from Claude Platform's Rate Limits API, shows the organization's value for that limiter type. It matters because a workspace override can't raise the effective ceiling past it. The API stores an override that exceeds the organization's limit for the same limiter type, yet it enforces whichever of the two is lower. In this entry the override of 2,000 is below the organization's 4,000, so 2,000 applies:

```json
{
  "type": "requests_per_minute",
  "value": 2000,
  "org_limit": 4000,
  "source": { "type": "workspace" }
}
```